CAGR consensus, in the calculation reference of the Pitch Agent plugin's pitch-deck skill (`calculation-standards.md` in Anthropic's anthropics/financial-services repository), combines several estimates of a compound annual growth rate by using their central cluster. The highest and lowest estimates are excluded as outliers, and the range of what remains becomes the consensus.

```
Sources: 10.6%, 16.4%, 17.2%, 19.0%, 22.7%
Exclude outliers: 10.6% (low), 22.7% (high)
Central cluster: 16.4%, 17.2%, 19.0%
Consensus: 16-19% or 16-17% (conservative)
```